**Self-hosted worker on AWS, async tools on. Which credentials must stay out of reach of tool calls?**

Two groups. First, never give a Claude Managed Agents agent a Developer API key or a Claude API access token. With async tools (which let the agent keep working while calls run), the agent starts scripts that make tool calls, and a script holding either credential can confirm its own call, which defeats the approval step.

Second, your self-hosted worker's AWS credentials let a script do the same thing, and so do Google Cloud credentials on a worker there. Run tool calls where they can't reach those credentials, and where they can't reach the cloud metadata server either.